An instruction such as "Be very serious at all times." can be given to Claude as a system prompt, alongside the conversation's messages. A Go program using the Anthropic Go SDK wraps the wording in an `anthropic.TextBlockParam`, puts that block in a slice, and assigns the slice to the request's `System` field within `anthropic.MessageNewParams`.

```go
params := anthropic.MessageNewParams{
	Model:     anthropic.ModelClaudeOpus5_6,
	MaxTokens: 1024,
	Messages: []anthropic.MessageParam{
		anthropic.NewUserMessage(anthropic.NewTextBlock("What is a quaternion?")),
	},
	System: []anthropic.TextBlockParam{{Text: "Be very serious at all times."}},
}
```